Creating a poll, listing polls, and getting a poll's results or participation each have a matching tool name in one Claude integration. In that order, the names are `create_poll`, `list_polls`, `get_poll_results` and `get_poll_participation`. All four are provided by Geekbot, the Slack and Microsoft Teams assistant whose Claude marketplace tagline is "Run standups and polls" and whose Claude feature depends on a paid Geekbot plan.